**Before I change `slack` on a Claude Tag channel resource, what should I save? Isn't everything already in my Terraform files?**

Not everything is. Changing `slack` replaces `anthropic_beta_claude_tag_slack_channel`, and the apply removes the old channel from Claude Tag for good. The new channel doesn't receive the old one's sessions or memory, or any configuration that Terraform doesn't show, such as the list of plugins.

Do two things before applying:

1. Open the old channel in claude.ai and check it for configuration that Terraform doesn't show.
2. Export any transcripts that you must keep. Transcripts name the channel by its agent ID.

The plan for this change also fails while `deletion_protection` is `true`. The Claude Tag API is in beta, for Claude Enterprise organizations only.